**We route quick classification jobs to Haiku on both Google Cloud and Foundry. Which Haiku versions can think adaptively there?**

Just one: Claude Haiku 5.5 is the only Haiku model listed for adaptive thinking. That feature leaves it to Claude to decide, on every request, whether to think and for how long, with no token budget set by you. Claude Haiku 5.5 offers it through the Messages API on Claude Models on Google Cloud (Google managed), on Microsoft Foundry (hosted on Anthropic), and on Microsoft Foundry (hosted on Azure), so either Foundry hosting option works. If Claude Haiku 5.5 thinks more than your classification jobs need, lower the effort setting, because a prompt doesn't reliably reduce thinking on this model.